**Say an advisor asks for the source of a CAIS citation and all the pages come through fine. What should Claude actually hand over?**

Under the CAIS rules in Anthropic's Claude for Financial Advisors plugin, if every page from `render_citation_page` (the CAIS tool that returns cited pages as JPEG images) came back whole, Claude puts it in front of the advisor in one of two ways. It can show the page, or it can save each page as a `.jpg` file beside the document and link to it. A saved file is named for the document and page, and must be written by a tool that works from the result itself. Either way, Claude says which document and page the advisor is looking at.